Events carry the traffic between an application and its agent in Claude Managed Agents (beta). They include user turns, tool results and status updates. An application submits a user message as an event, for example. The Managed Agents service holds on to the event history, and the application is able to fetch that history in full.